The 1-hour duration of Claude prompt caching costs extra and is requested inside `cache_control`:

```json
"cache_control": {
  "type": "ephemeral",
  "ttl": "1h"
}
```

It suits three situations. Prompts are likely reused less often than every 5 minutes but more often than hourly. Latency is important and follow-up prompts might be sent after more than 5 minutes. Or better rate limit utilization is the goal, because cache hits are not deducted against the rate limit.